A developer at Rafael's insurance-software company hits her spending cap and asks when she can work again. Rafael, who runs the company's Claude apps gateway, also has trouble telling which upstream failed when a warning names only a provider that several of his upstreams share. An upstream is an endpoint the gateway sends calls to.

Claude Code 2.1.319 improved both messages. The gateway's spend limit error was changed to read like this:

```
spend limit reached · resets Dec 1
```

If `admin.blocked_message` is set, its text follows, so Rafael can add a line telling developers whom to contact. The release also changed the gateway's warnings about a failed upstream call: each names the upstream, not only its provider, which lets Rafael identify the one that failed.